**A yes-or-no question in an MCP form**

Oluwaseun's warehouse server asks whether a parcel needs gift wrapping and gets back "y", "sure", "nope" and "maybe later". He has been growing a lookup table of spellings to turn these into true or false.

A boolean field removes the need for the table. In the Model Context Protocol (MCP), specification 2026-07-28, a server collects non-sensitive input through a client form by sending `elicitation/create` in form mode, and a true-or-false property is written as a `BooleanSchema`. It requires `type: "boolean"` and optionally takes `title`, `description` and a `default` that is itself a boolean.

```json
{
  "type": "boolean",
  "title": "Display Name",
  "description": "Description text",
  "default": false
}
```

He changes the title to "Gift wrap", keeps `default` as the unquoted value `false`, and places the object under `properties` in his `requestedSchema`.